**Which credentials to give a container that runs Claude Code**

Repository-scoped tokens and short-lived tokens are the preferred way to provide access inside an isolated container where Claude Code works. The alternative to avoid is mounting secrets from the host, with `~/.ssh` and cloud credential files being the typical cases. An engineer tempted to mount their SSH directory should use a token limited to that one repository instead. This guidance belongs to the development container (dev container) setup for Claude Code, where the container's isolation is substantial but does not stop every attack.